Three timestamps are filled in and two values are empty in a sample reply to canceling a Claude batch. `created_at`, `expires_at` and `cancel_initiated_at` carry times, the last one being `"2024-09-24T18:39:03.114875Z"`. `ended_at` and `results_url` are both `null`. The remaining fields are `id`, `request_counts`, `type` with the value `"message_batch"`, and `processing_status` with the value `"canceling"`. This object is what the cancel endpoint of the Message Batches API returned in that example.